A connected tool that no longer works may have been switched off for the whole organization. On Claude Team and Enterprise plans, a person whose tools fail inside the company search project should find out if the connector (the link between Claude and a work app such as Slack) was recently disabled organization-wide. This check is part of troubleshooting enterprise search, the "Ask Your Org" project, where Owners control which apps are connected.